An engineering manager at a sporting-goods company is deciding whether to base a project on the anthropics/commerce-agents repository. She asks what terms it comes under, whether fixes will keep arriving, and whether her team can send its improvements back.

The repository, Claude Commerce Agents, is copyright 2026 Anthropic PBC and is licensed under the Apache License 2.0. Its README describes it as a reference implementation and states that "it is not maintained and does not accept contributions."

That answers all three questions. The terms are those of the Apache License 2.0. She should not plan around upkeep of the repository, since it is not maintained. Changes that her team makes will not be taken in as contributions, so they stay in the team's own copy.